A team maintaining a documentation site wants its assistant to begin each job with the site's repository and a style guide file already in its workspace. So far, their first message tells the assistant to go and gather these things itself. They also plan to hook up a memory store partway through long jobs.

The optional `resources` array on session creation in Claude Managed Agents covers the first need. It accepts files, GitHub repos or memory stores and attaches them to the container at startup. The container is the isolated compute instance where the agent's tools, such as bash and file operations, execute. The team lists the repository and the style guide in `resources` when calling `client.beta.sessions.create()` in the TypeScript or Python SDK.

The second plan has to change. Memory stores are session-create-only and cannot be added later through `resources.add()`. A job that may need one must list it in `resources` in the create call.